A support team at a logistics company keeps its troubleshooting articles in an internal knowledge base. An engineer there has already wrapped the search function in a Model Context Protocol (MCP) server, but that server runs on the company's private network, where Claude has no route to it. Agents currently copy article text into prompts by hand.

An MCP tunnel addresses this gap. It gives Claude a path to an MCP server inside a private network, so Claude can search the knowledge base through the server the engineer already built.

Getting started depends on where the search will be used. For an app built with the Messages API or Claude Managed Agents, the engineer requests access to the research preview of MCP tunnels on Claude Platform. For staff working in claude.ai under Claude Enterprise, the company asks its Anthropic account team for access.